Enterprise Frontier Safeguards (EFS) uses automated safety monitoring that analyzes data stored directly on infrastructure the customer controls. As of Anthropic's announcement at AWS re:Invent, EFS was in public beta for eligible customers, and Anthropic said it will also be available in AWS AI Factories. One limit applied at that time: EFS did not cover Claude Managed Agents sessions.